**Do I have to list every built-in tool by name on a Claude Managed Agents agent? I want all of them except web access.**

Only the exceptions need names. In the `agent_toolset_20260401` entry, `default_config` sets the defaults for the built-in tools, and `configs` adjusts individual ones (TypeScript):

```typescript
tools: [
  {
    type: "agent_toolset_20260401",
    default_config: { enabled: true, permission_policy: { type: "auto" } },
    configs: [
      { name: "web_fetch", enabled: false },
      { name: "web_search", enabled: false },
    ],
  },
],
```

This enables the toolset under the `auto` policy and turns off the two web tools. With `auto`, a call can pause for your approval. Answer `deny` when nobody is watching the run, and never answer `allow` to every paused call. Your own `type: "custom"` tools can be added to the same `tools` array.